**Getting a one-line summary of a Claude Code session**

After you have been away from a session, Claude Code shows a session recap automatically. You don't need to step away to get a brief summary, though. When you want a single line describing the current session right now, type `/recap` at the start of a message and Claude Code generates it on request.